Hana administers IT systems, and a colleague has handed her the identifier of one saved version of something from a Claude chat. She has no use for its title or size and wants to read what it actually says.

The Claude Compliance API has an endpoint that downloads the content of an artifact version for compliance purposes:

```
GET /v1/compliance/apps/artifacts/{artifact_version_id}/content
```

The placeholder `artifact_version_id` stands for the ID of the version to download. With an ID in the form `claude_artifact_version_abc123`, Hana's request looks like this:

```
GET /v1/compliance/apps/artifacts/claude_artifact_version_abc123/content
```

The `/content` ending matters. The same path without it is a different endpoint, which returns only the version's metadata and omits the content body.